**Q: What are the steps to ship a new plugin version from an HTTPS-hosted marketplace in Claude Desktop on 3P? Last time some users suddenly couldn't add plugins.**

For a `url` marketplace, publish the new archive first, then update that archive's `url` and `sha256` in `marketplace.json`, the catalog file. If the marketplace is pinned, meaning its configuration entry sets `manifestSha256` to fix the version devices get, also update `manifestSha256` and deploy the configuration.

A stale pin may explain what your users hit. In Claude Desktop 19.39161.0 or later, users can't add plugins from the marketplace while their `manifestSha256` doesn't match the file.